`web_tools.blocked_domains` blocks the domains you list for all agents on a self-hosted Claude Managed Agents server. It can't be used together with `web_tools.allowed_domains`, so a server has either a block list or an allow list. Being a domain list, it has no effect on search queries, each of which still reaches the search service. Adding it and applying the change also turns on the `web_search` and `web_fetch` tools.